**Q: I'm new to Claude Managed Agents on Amazon Bedrock and want to archive one of my sessions. Do I identify it by its title, or by the agent's ID?**

Neither one. The beta Archive Session endpoint on Amazon Bedrock identifies the target by `session_id`, its only path parameter. That value is a string holding the unique identifier of the session to archive, and it goes directly in the URL: `POST /anthropic/v1/sessions/{session_id}/archive`.

A session ID looks like `sesn_011CZkZAtmR3yMPDzynEDxu7`. In the example session object, this value is the top-level `id` field, which is separate from `title` ("Claim 2291") and from the agent's own ID (`agent_011CZkYpogX7uDKUyvBTophP`). With that example session, the path becomes:

```
/anthropic/v1/sessions/sesn_011CZkZAtmR3yMPDzynEDxu7/archive
```